Two teams at an online auction house share a rule: Claude calls must leave through the same networking object that each service already configures. The lot-description service is Python, the bidder chat is TypeScript, and the settlement reports are Java.

The Anthropic SDK allows its HTTP client, the component that sends the request, to be replaced when the SDK client is created. Each of the three languages names the setting differently. Python takes `http_client`:

```python
from anthropic import Anthropic

client = Anthropic(http_client=shared_http_client)
```

Here `shared_http_client` stands for the service's own object. The TypeScript chat sets `fetch` at creation, and the Java reports use `ClientOptions.builder().httpClient()`.

Any middleware these services registered, meaning code hooked in around requests and responses, continues to run. The replacement HTTP client receives a request after all middleware has run its "before" code.